Entries in `egress.allowed_hostnames` tell the egress gateway of a self-hosted Claude Managed Agents server which hosts it may connect to for your sandboxes. The gateway is the `cma-egress` proxy between sandboxes and the internet. Each entry is one exact public hostname, such as `api.github.com`, and wildcards aren't allowed. Make the list complete: any host that your agents' commands download from belongs on it.